**If a feature disappears from MCP, how do I later find out that it existed and which version last had it?**

SEP-2596 (created 2026-04-17), the Model Context Protocol's feature lifecycle and deprecation policy, requires a trail. When a removal decision is taken, the feature is deleted from `schema/draft/schema.ts`, if it has a definition there, and from the draft specification prose. The changelog for that revision then gains an entry under the "Removed" heading, which links to the deprecation SEP and to the last Final revision that contained the feature.

There is also the deprecated registry, a single page that lists features on their way out. On removal, the feature's row moves to that page's Removed section and links to the changelog entry, so the registry doubles as a historical record.